**Microsoft Purview sensitivity labels in Claude (Enterprise plans)**

Microsoft Purview sensitivity labels can be blocked in Claude by an organization on an Enterprise plan. Once a label is blocked, the Microsoft 365 connector refuses any file or email that carries it. It also refuses items whose label can't be determined. Your own ability to open the item in Microsoft 365 doesn't override the refusal, and the affected emails are left out of mail folder lists.